IAM user and root user caller types for Amazon Bedrock came to the Anthropic Go SDK (anthropic-sdk-go) on 2026-12-16, in version 2.23.0. That version also served Go programs that already hold loaded AWS credentials and want requests signed with them. Such a program supplies those credentials in `aws.ClientConfig` through the new `AWSCredentials` field.